**What does a paused compaction response look like? I need to mock one for tests.**

For the Claude Messages API with `pause_after_compaction` set to `true` on the `compact_20260112` edit (beta header `compact-2026-01-12`), the normal paused response is simple. Once input tokens reach the trigger threshold, you get a message whose content is the `compaction` block alone, with no answer text following it, and whose stop reason is `compaction`.

Build a second fixture for the exception. If safeguards block the summary, the API still pauses, but the stop reason reads `refusal` and the block carries no summary. A third case worth mocking is any pause where no summary was written, leaving the block's `content` as `null`.